An engineer at a small architecture firm wants Claude to read a specification PDF that a supplier emailed him. His firm uses Claude on a Team plan, and he wonders whether anything has to happen at the organization's end before he can set it up himself.

It does, and it is an administrative step. On Claude's Team and Enterprise plans, an Owner or Primary Owner must enable the Gmail connector before members can have Claude download and work with files attached to their emails. He asks the firm's Owner to enable it. After that, he connects Gmail on the Connectors page, makes sure code execution and file creation are on in chat, and asks about the PDF. Opening attachments still isn't available in every organization, or where the organization sets reading email to need approval or blocks it.